Two engineers at a logistics firm both run Claude Code v2.1.340 and use the same internal MCP server, which offers packaged instructions for writing shipping manifests. Tomasz added the server directly in his terminal with `claude mcp add` and sees the instructions. Wen added it as a connector on claude.ai and sees none of them.

The instructions are skills delivered with Skills over MCP, the feature that lets an MCP server give Claude skills through the MCP Skills extension. The minimum Claude Code version depends on how the server was added:

* Skills from a connector added on claude.ai require Claude Code v2.1.347 or later.
* Skills from other servers require Claude Code v2.1.331 or later.

Version 2.1.340 clears the second bar but misses the first, so Wen needs v2.1.347 or later. In both cases, skills load only in supported Claude Code setups.